Three parsers sit in Amara's agent gateway: one for updates she fetches from MCP servers, one for updates arriving over an open stream, and one for those posted to her callback URL. She suspects that they duplicate each other.

With the MCP Events extension (SEP-3415, Final, created 2026-10-05), one parser can read the event itself, because all three delivery modes use the same structure, `EventOccurrence`. It appears as each entry of `events[]` in an `events/poll` result, as the params of `notifications/events/event` in push delivery, and as the body of a webhook event delivery.

Two differences remain for her code to handle. Push notifications additionally carry the stream's subscription ID in `_meta`. Webhook delivery also sends control bodies that are not events, so her endpoint cannot assume that every POST it receives is an `EventOccurrence`.